**I'm new to all this and tempted to just start pasting my results into an AI. Does AI Fluency for Scientists say anything about what to do first?**

It does. The Claude Academy course AI Fluency for Scientists (beta) has a section titled "Lay the groundwork," and it deals with the step before you give an AI your work. There you develop a plan covering two questions: how you will collaborate with the AI, and which data you feel comfortable sharing with it. When you finish the section, you understand different approaches to collaborating with AI, and you have rules for what you want to share.